A platform engineer at a game studio is about to connect three identity providers to Anthropic. The first publishes standard OIDC metadata, the second serves its keys at one fixed address, and the third gave her a key file. She wonders how Anthropic will check token signatures for each.

When she registers them through the Claude API's beta Create Federation Issuer endpoint (`POST /v1/organizations/federation_issuers`) for workload identity federation, the `jwks` field determines how signing keys are obtained. Its `type` selects one of three shapes:

- `discovery` resolves keys through the issuer's OIDC discovery document.
- `explicit_url` fetches keys from a fixed JWKS (JSON Web Key Set) URL.
- `inline` uses a static key set that she provides.

Her providers map to those types in that order. For the first one she can leave `jwks` out, because the default is OIDC discovery.